A UDP receive buffer size warning from cloudflared is not an error. cloudflared is the part of an MCP tunnel stack on Claude Platform (research preview) that connects outbound to the tunnel edge, and it might log this warning as a tuning hint for the QUIC protocol. If the tunnel won't connect, the common causes are a missing, expired or miscopied `TUNNEL_TOKEN` and a firewall blocking outbound TCP/UDP on port 7844.